**Sending a chart and its exact data points together**

A temperature chart shows a trend, but values such as 62.1 and 63.4 are better delivered as exact fields than read off a picture. A TypeScript `tool()` handler in the Claude Agent SDK can return both in one result:

```typescript
return { content: [{ type: "image", data: chartPngBuffer.toString("base64"), mimeType: "image/png" }], structuredContent: { series: "temperature_2m", unit: "fahrenheit", points: [62.1, 63.4, 65.0, 64.2] } };
```

The rendered PNG bytes live in a `Buffer` named `chartPngBuffer` and go out as a base64 image block. The series, unit and points go in `structuredContent`, a JSON object outside the `content` array.